# Per-user activity in the Claude API: the List User Activity endpoint

An organization on a Claude Enterprise plan can ask the Claude API what each of its members did on a particular day. The call belongs to the beta organization analytics API and is named List User Activity:

```http
GET /v1/organizations/analytics/users?date=2026-03-10
```

The API key that makes the request must carry the `read:analytics` scope. The response holds one set of activity metrics for each user in the organization, and the rows come back sorted by email address unless another sort is requested.

**Choosing the time window.** There are two ways to say which period is wanted, and a request uses only one of them. `date` names a single UTC day in YYYY-MM-DD form. `starting_date`, also a UTC date in that form, marks the inclusive start of a range and switches the endpoint into rollup mode, where each entity gets one row aggregated over the whole range instead of one day. Neither parameter accepts a day before 2026-01-01.

**Freshness.** Data usually becomes available with a lag of one day, although the lag varies by query. A request for a date that is too recent fails with an error that names the latest day available. Figures may still be revised by a few percent during the days that follow.

**Paging.** Results are cursor-paginated. `limit` sets the page size from 1 to 1000 and defaults to 100. When a response includes a `next_page` value, it is passed back unchanged as `page`:

```http
GET /v1/organizations/analytics/users?date=2026-03-10&limit=500&page={next_page}
```

The cursor is opaque, so a client should not parse it or build one itself.